**Which beta string does the Python SDK want when I detach our storage bucket from a Claude workspace?**

Pass `efs-2026-10-01` in `betas`. Enterprise Frontier Safeguards (EFS) is in beta, and the Admin API update that takes a customer-owned S3 bucket off a workspace's Sealed Safety Data storage looks like this in Python:

```python
import anthropic

client = anthropic.Anthropic()

workspace = client.beta.organization.workspaces.update(
    "wrkspc_01JwQvzr7rXLA5AGx3HKfFUJ",
    inference_data_privacy={
        "safeguards_storage": {"type": "internal"},
        "human_review": {"type": "enabled"},
    },
    betas=["efs-2026-10-01"],
)
```

Swap in your own workspace ID. The `human_review` entry is deliberate: it switches Anthropic Human Review back on, since Anthropic might refuse a detach that would leave Anthropic Human Review off. Note also that setting `safeguards_storage` to `internal` takes the workspace off EFS.